Stale release or security finding? For a failed checkpoint signature on the Access Transparency transparency log (beta), the release is at fault only when two things hold: the checkpoint carries the hash of the ECDSA key published as signing on the run date (either key on a planned switch date, as the checkpoint names), and the verifier trusts a different ECDSA key. Installing the release with the signing key resolves that. Everything else is a finding, including an unlisted hash. The ML-DSA-65 hash on checkpoints signed from February 5, 2027 matters only if built into your release. `axt-verify` prints these hashes as 8 hex digits.